The codebase of a beekeeping-supplies chatbot is full of home-made plumbing: a loop that executes tool calls, a function that shrinks old history, a wrapper that logs each request, and code that converts replies into typed objects. The maintainer wants to swap these for official SDK pieces, beginning with the ones that aren't prerelease.

On Claude Models on Google Cloud (Anthropic managed), the SDK-side features split into two sets.

No beta label: SDK middleware, SDK tracing and typed structured output helpers. These are the candidates for the request wrapper and the typed objects, so they go first.

Beta: the tool runner and the tool runner compaction helper, which match the loop and the history function. Memory tool helpers, client-side MCP helpers, client-side fallback, and the browser and computer use SDK toolsets are also in beta on this offering.